Validation in the Set Workspace Rate Limits endpoint of Claude Platform's Rate Limits API (not available on Claude Platform on AWS) covers the whole request before anything changes. The list endpoints can return limiter types that can't be set, such as `enqueued_batch_requests`, and sending one produces a 400 error. This Anthropic Python SDK call therefore fails, and its valid first entry isn't applied either:

```python
client = anthropic.Anthropic()

client.organization.workspaces.rate_limits.update(
    "rlt_01EyY8kq14eviKJPgepbgBH4",
    workspace_id="wrkspc_01JwQvzr7rXLA5AGx3HKfFUJ",
    limits=[
        {"type": "requests_per_minute", "value": 100},
        {"type": "enqueued_batch_requests", "value": 1000},
    ],
)
```